A volunteer at a community library wants a small command-line tool that asks Claude to draft blurbs for donated books. She knows C# but has an empty folder and no idea which files she must create by hand.

None of the project plumbing needs to be handwritten. The standard setup for the official Anthropic C# SDK, the library for calling the Claude API from .NET, has four steps: create a console project, add the package, edit `Program.cs`, and run.

```bash
dotnet new console
dotnet add package Anthropic
# edit Program.cs
dotnet run
```

Following this order gives her the `.csproj` project file and the reference to the `Anthropic` package. Her own work goes into `Program.cs`, where she creates an `AnthropicClient` and sends the blurb request. Each later change is another edit followed by `dotnet run`.